Two disclosures need attention before shipping an iOS or macOS app that calls Claude Opus 5.6 or Claude Fable 5.2 through App Attest, which authenticates Claude API requests sent from the device. Both the privacy policy and the App Store privacy details should state that data is retained. For these calls Anthropic keeps the request, the earlier messages it contains, and the response. The obligation comes from the 30-day data retention required by Covered Models, the group these two models belong to.